Late in a shift, a systems administrator named Aisha wants to inspect one of her organization's Claude spending caps straight from a terminal, without writing a program. She has the cap's ID and an API key.

A single curl command against the Claude API's beta Get Spend Limit endpoint does it. A spend limit is a configured cap on metered spend for one scope and period. She stores its ID in `SPEND_LIMIT_ID` and her key in `ANTHROPIC_API_KEY`, then runs:

```bash
curl https://api.anthropic.com/v1/organizations/spend_limits/$SPEND_LIMIT_ID \
    -H 'anthropic-version: 2026-10-21' \
    -H "Authorization: Bearer $ANTHROPIC_API_KEY"
```

The key travels as a Bearer token in the `Authorization` header. On success, the API answers with HTTP 200 and the spend limit as JSON.